A developer looking for changelog details inside the Zoom Video SDK for macOS package will find pointer links and nothing more, because the changelog content is hosted outside the package. That finding is flagged as drift to watch in the macOS versioning and compatibility reference, part of the partner-built Zoom plugin for Claude, which helps plan, build and debug Zoom integrations.